**What a sales report request in Claude.ai should contain**

A sales report request in Claude.ai begins with connecting the CRM, the customer relationship management tool that holds the deal data. The prompt then gives Claude the timeframe, the metrics and the segments to analyze, describes who will read the report, and lists any specific questions it should answer. One example asks for a Q4 report for an exec team meeting, covering October through December in HubSpot and split into Enterprise, Mid-Market and SMB.